`match.audience` is a String in the match conditions of a federation rule, as returned by the Anthropic Terraform provider's `anthropic_federation_rules` data source. It is compared exactly with the `aud` claim of the JWT (JSON Web Token), and if `aud` is an array, any element can match. Omitting the field does not remove the audience check: `aud` must then equal Anthropic's expected audience for the issuer. Setting the field overrides that default.